**Decision guide: choosing `url_sources` values for Claude's web fetch tool**

The web fetch tool in the Claude Messages API retrieves a URL only if it appeared earlier in a user message, a client-side tool result, or a previous web search or web fetch result. The optional `url_sources` parameter narrows that list. It is accepted by `web_fetch_20250910`, `web_fetch_20260209`, `web_fetch_20260309` and `web_fetch_20260318`.

| Key | Covers | Accepted `type` |
|---|---|---|
| `user_input` | User messages | `"all"`, `"none"` |
| `client_tool_results` | Client-side tool results | `"all"`, `"none"`, `"only"`, `"except"` |
| `server_tool_results` | Earlier search or fetch results | `"all"`, `"none"`, `"only"`, `"except"` |

**All three sources are acceptable.** Omit the parameter, because every key defaults to `{"type": "all"}`.

**A fixed set of tools should supply links.** Use `"only"`. A tool you add to `tools` later stays out of the set.

**One tool should be left out.** Use `"except"`, and expect later additions to count as sources.

**No client tool should supply links.** Use `"none"`. This covers tools that return text Claude wrote by indirect routes, such as an error message quoting its input:

```json
{
  "type": "web_fetch_20260318",
  "name": "web_fetch",
  "url_sources": { "client_tool_results": { "type": "none" } }
}
```

Filters list tools as `tool_reference` objects, for example `{"type": "tool_reference", "name": "web_search"}`. A `server_tool_results` filter names `web_search` or `web_fetch`, and a `client_tool_results` filter names client tools. The request fails with an error when a name has no matching tool of the right kind in its `tools` array.

A fetch of a URL that appeared only in an excluded source, or nowhere earlier, returns the `url_not_in_prior_context` error code.